**Firmer guardrails as accelerators: Spotify's position**

The idea that firmer guardrails work as accelerators rather than as constraints is part of how Spotify approaches developer experience for agents. Spotify, which built the background coding agent Honk on the Agent SDK, set out its reasons for this view at Code with Claude in London. The session explaining it was given by Niklas Gustavsson, Spotify's Chief Architect & VP of Engineering.